"Our admin page doesn't look like the one my colleague described," says a developer at a podcast hosting startup. The company connected Claude to its episode catalog early on, and the developer now wants to swap the connection's signing authority.

The mismatch may mean that the MCP tunnel in claude.ai is a research preview tunnel. Any one of three signs on the tunnel's page identifies one:

- It shows a **Beta** badge.
- It shows **Beta token**.
- It has no **Connect tokens** section.

An Owner reaches the page from **Organization settings > Tunnels** in claude.ai. If a sign is present, the developer holds off on the Claude Enterprise procedures for replacing a tunnel's certificate authority (CA). Research preview tunnels have their own upgrade guidance, Upgrading from research preview, which is the thing to read first.